**Does the Python `AnthropicAWS` client need a special parameter or mode for generated short-term tokens, as opposed to keys made in the AWS Console?**

No. On Claude Platform on AWS, a short-term token (a time-limited key generated from your AWS credentials) goes to the SDK exactly as an AWS Console-generated API key would. In Python that means the `api_key` argument:

```python
from token_generator_for_aws_external_anthropic import TokenGenerator
from anthropic import AnthropicAWS

token = TokenGenerator(region="us-west-2").get_token()

client = AnthropicAWS(api_key=token, aws_region="us-west-2")
```

`TokenGenerator` comes from AWS's Python token-generator library, and `get_token()` returns the token. `AnthropicAWS` is the Python SDK's client for Claude Platform on AWS, which is in beta. The SDK won't refresh the token, so once it expires, call the generator again and build a new client.